**Decision guide: what should Claude own in Claude Tag?**

Claude Tag lets Claude run independently across multiple channels with several tasks in progress at once. It takes on work that used to need prompt after prompt, which lets you steer at team level. Three questions help decide how much to hand over.

**How much of this kind of work have you verified?** Extend trust a step at a time, and judge each kind of task separately. If you have checked little of Claude's output on a kind of task, keep it as a task you check. As you verify more and start to trust what it produces, scope Claude to larger pieces or projects that involve more continuous work and decision-making.

**Is it something you keep healthy over time?** That quality makes work a good ongoing job. Examples include a launch, a stream of decisions, and a resource that people depend on. With a launch, Claude watches the tracker and the channels, works out why something is stuck, finds what is missing, and brings you the decisions only you can make.

**Can you say which decisions come back to you?** An ongoing job that Claude runs needs clear lines on this point, so draw them as part of the handover.

Teams at Anthropic follow the same approach. They delegate work in bounded ways, reserve human judgment for the calls that need it, and improve the system as Claude learns what works.